Launch Reviewer and Marketing Claims Checker are agents in the `product-legal` plugin of Anthropic's Claude for Legal. Launch Reviewer reviews a product launch against the team's risk calibration. Marketing Claims Checker flags copy that needs substantiation, reframing or cutting. Their reviews and flags are drafts for an attorney to check, not legal advice. Launch Reviewer's command is the first of these:

```
/product-legal:launch-review
/product-legal:marketing-claims-review
```